Anthropic webhooks are workspace-scoped, the setup guide for the Linear × Claude Managed Agents quickstart warns. An endpoint registered in the Console receives events only for sessions in that same workspace. If your Anthropic credentials belong to workspace A and the endpoint was registered in workspace B, the result is "zero deliveries, silently". To fix it, match the workspace picker on the Console's Webhooks page to the Workspace column on your API key, or to the workspace that `ant auth login` signed you into.